The CorralData connector for Claude has five board tools and three board filter tools. The board tools are `list_boards`, `get_board`, `create_board`, `update_board` and `duplicate_board`. The board filter tools are `list_board_filters`, `get_board_filter` and `create_board_filter`. Boards are among the CorralData objects, together with datasets and widgets, that the connector lets Claude read and write, according to its Claude marketplace listing.